For response-handling code, Anthropic's text watermark creates no work. The watermark is carried by text that supported Claude models generate, and it puts no additional tokens and no hidden characters into that text. Code that reads a Claude API response and then stores, displays, or forwards the output can therefore run unchanged. The support article "How Claude marks AI-generated content" lists which models and platforms the watermark covers.